**Request fields that move data outside a ZDR arrangement**

Adding `skills` or `mcp_servers` to a Claude `/v1/messages` request brings in data that is kept under standard retention policy, even for an organization with zero data retention (Legacy ZDR, or EFS ZDR, the beta Enterprise Frontier Safeguards arrangement). HIPAA readiness doesn't cover that data either, so protected health information must not pass through these features. The fields belong to Agent Skills (also reached at `/v1/skills`) and the MCP connector. MCP tunnels, a research preview at `/v1/tunnels`, are likewise ineligible for ZDR and HIPAA.